**Listeners in the email-agent demo only fire on incoming mail, right?**

They cover more than that. A listener in the Claude Agent SDK email-agent demo, a TypeScript script that reacts to an event, can subscribe to any of six event types through the `event` field of its `config`:

- `email_received`: a new email arrives
- `email_sent`: the user sends an email
- `email_starred`: an email is starred
- `email_archived`: an email is archived
- `email_labeled`: a label is added to an email
- `scheduled_time`: time-based, driven by cron

Five of them are tied to email activity. The sixth, `scheduled_time`, runs on a schedule, which suits jobs like a daily summary, and it needs a cron scheduler.